**Q: New to this API. Can I count on `settings` always being an object when I read the Claude Code defaults, or can it be empty somehow?**

It can be `null`, so handle that case. In the `BetaClaudeCodeRBACGroupDefaultManagedSettings` object returned by `GET /v1/organizations/claude_code/managed_settings/rbac_group_default`, `settings` is a map containing the default Claude Code settings document. It is `null` instead when no defaults are set, or when the stored document can no longer be read.

Waiting or retrying won't fix the second case, because an unreadable document keeps showing as `null` until someone replaces it. The `updated_at` field separates the two cases, since it is `null` only when nothing is set. This endpoint is in the Claude Code Managed Settings API, a beta for Claude Enterprise organizations only.